# How to request approval for a Claude connector's file hosts

Claude exchanges files with a connector's tools (an experimental feature called file transfers) only after Anthropic approves the hosts that store those files. Approval applies to a Connectors Directory listing, so submit your connector for a listing first if it isn't listed yet.

Sign in to the developer portal with an account that can manage the listing, then follow these steps:

1. Go to claude.ai/directory/manage, open your connector, and select the **Settings** tab.
2. Under **File hosts**, click **Add hosts** (**+**). If a message there says that requests aren't available for your organization, email the listing's name and your hosts to `directory@anthropic.com` instead.
3. Enter the full name of every host that Claude sends files to or gets files from. The limit is 50 hosts across all regions. Include the MCP server's host if files go through the server. When your storage generates host names, enter a wildcard, such as `*.downloads.example.com`.
4. Click **Submit for review**.

## After you submit

Each host is marked **In review** until a reviewer decides, and then it changes to **Approved** or **Not approved**. Click a **Needs your reply** status to answer the reviewer, and click **Not approved** to see the reason. Allow five minutes after approval before you use a new host.

To remove a host, click the trash can button on its row. A reviewer approves removals as well as additions.

## Before you launch

An approved host works for everyone who uses your connector and has file transfers, including people outside your team. Show your file tools only to your test accounts until you are ready to launch.